**How to Describe an Initiative to /compliance-check**

The `/compliance-check` command in Anthropic's Legal Productivity Plugin reviews a proposed action, product feature, marketing campaign or business initiative. The argument is a description of what is planned:

```
/compliance-check $ARGUMENTS
```

The skill behind the command gives three tips for writing that description.

**1. Be specific.** "We want to email all our users" is better than "marketing campaign."

**2. Include the geography.** Compliance requirements vary by jurisdiction. The same concern appears in the skill's handling of data subject requests, which are individuals' requests about their own personal data. To find the governing regulation there, it asks where the person is located, which laws follow from the organization's presence and activities, and what requirements and timelines those laws impose.

**3. Mention the data.** The personal data involved drives most compliance requirements.

One of the skill's own sample inputs names a plan, two locations and a kind of data:

```
/compliance-check We need to process EU customer data in our US data center
```

The skill's list of eight data subject request types also shows that some rights are tied to particular laws. Opting out of sale/sharing is labeled CCPA/CPRA, and limiting the use of sensitive personal information is labeled CPRA. The other six carry no such label: access to a copy of personal data, rectification of inaccurate data, erasure or deletion (the "right to be forgotten"), restriction of processing, portability in a structured, machine-readable format, and objection to processing.

The command's output is not legal advice, and qualified legal professionals should review it.